`SKILL.md` is the one required file in a custom skill for Claude, a folder of instructions that Claude loads when a task matches. The file must open with YAML frontmatter, and that frontmatter must contain two string fields, `name` and `description`. Everything below the frontmatter is the markdown instructions Claude follows once the skill loads.

```markdown
---
name: brand-guidelines
description: Apply Acme Corp brand guidelines to presentations and documents, including official colors, fonts, and logo usage.
---

# Brand Guidelines

Apply these standards when creating presentations, documents, or marketing materials for Acme Corp.
```